`role: "system"` messages give Claude Opus 5.6 new instructions partway through a conversation without an edit to the `system` prompt. Appending one keeps the conversation append-only, as the model's prefix check on resent thinking blocks requires, and it preserves prompt cache hits. The pattern needs a supported platform. Claude Opus 4.7, 4.6, 4.5, 4.1 and Claude Sonnet 5 don't support such messages, so code migrating from those models makes this change at the time it switches, not before.